**Per-user limits with App Attest**

*I want to cap free users at a few messages a day. Since each device gets its own token, I assume Anthropic can tell my users apart?*

That assumption is wrong. App Attest identifies your app, not the person holding the device, so the tokens Anthropic issues contain no end-user identity. A free-tier cap, like any other per-user logic, has to be handled in your app.

With `.appAttest` in Claude for Foundation Models (the beta Swift package for Apple's OS 27 Foundation Models framework), a token is narrow by design. It is scoped to your workspace, it expires after 1 hour, and it permits only two operations: sending messages and counting tokens. The package fetches replacements as tokens expire.